Jin, a housing clinic student, finds a general statement about landlords' duties in his draft memo and wonders whether he can rely on it as his state's law.

He can't yet. The `memo` skill in Anthropic's legal-clinic plugin (anthropics/claude-for-legal) lets Claude state a general rule framework as a starting point when it has high confidence in it, but the framework must be explicitly marked as unverified. The skill's example opens with "Framework (unverified — confirm for [State])." It says that most jurisdictions recognize an implied warranty of habitability requiring landlords to maintain conditions fit for human occupation, and that breach may give rise to rent withholding, repair-and-deduct, or rent abatement. It ends with a flag:

```
[VERIFY: [State]'s specific elements and remedies]
```

Jin has to confirm those elements and remedies for his own state.